**Design note: one result dict, read after the run**

In the Claude Cookbook notebook "Multi-agent teams under latency pressure and budgets" (September 18, 2026), the Python function `run_team` runs a lead Claude agent and its helpers through the Messages API, with `claude-fable-5-1` as the default model. Log entries are recorded without being printed, and what you need for inspecting the run comes back in one dict:

```python
return {
    "answer": answer,
    "seconds": round(clock.elapsed),
    "helpers": len(helpers),
    "budget": budget,
    "tool_calls": total_calls(hub),
    "usage": {agent: dict(counts) for agent, counts in hub.usage.items()},
    "log": hub.log,
}
```

Here `clock` is the team's shared timer and `hub` is the message hub that also stores usage and the log. `seconds` is rounded wall-clock time, `helpers` is the number spawned, `budget` is the latency budget in seconds or `None`, `tool_calls` is the total, and `usage` breaks tool calls down by agent.

Small reader functions turn this dict into text deterministically.

`print_summary(result)` draws on the top-level fields. It prints the answer together with the wall-clock seconds, the budget when there is one and the helper count. Below that come each agent's tool-call counts and the total number of task-tool calls. In the published smoke test, which had no task tools, the header read "ANSWER after 9s wall-clock, 4 helper(s) spawned:" and the total was 0.

`show_timeline(result)` combines `log` with `seconds` and `budget`. It sorts the events by time: the lead starting, the lead spawning helpers, each helper reporting and the lead answering. When the run had a budget, it computes `gap = round(budget) - result["seconds"]` and labels the answer as that many seconds "inside the budget", or "past the budget" when the gap is negative.